**Q: Can the charts go in an exhibits block at the back of an initiating-coverage report, with the text just pointing to them?**

They can't. The layout rules in Task 5 (Report Assembly) of the initiating-coverage skill, found in the equity-research plugin of Anthropic's anthropics/financial-services repository, list grouping charts at the end as a pitfall. Charts must be interspersed through the text, each placed immediately after the paragraph that discusses its topic, and they must be embedded in the document rather than merely referenced. Every page needs both text and visuals, with a target of 60-80% page density and a chart inserted every 200-300 words.